# Following a subagent through its life

A subagent is an agent that the main agent starts to handle part of a job. The Claude Agent SDK for TypeScript built up its view of subagent work over several 0.2 releases, and the additions are easiest to learn in the order in which a task unfolds.

Before any work starts, a host can see which subagents exist. Version 0.2.63 added the `supportedAgents()` method to the Query interface for viewing them. Naming one became unnecessary in 0.2.70, which made `AgentToolInput.subagent_type` optional; an omitted value defaults to the `general-purpose` agent.

Registration is the first event on the stream. The `task_started` system message, introduced in 0.2.45, is emitted when a subagent task is registered.

While a background agent works, `task_progress` events report on it in real time. They arrived in 0.2.51 and carry cumulative usage metrics, tool counts and duration. Those figures measure activity without describing it, and 0.2.72 supplied the description through the `agentProgressSummaries` option. Enabling it produces periodic AI-generated summaries for running subagents, both foreground and background, in the `summary` field of `task_progress` events.

A resume can be aimed at an agent that has not finished. Version 0.2.75 added the `queued_to_running` status to `AgentToolOutput` for that case, returned when `Agent({resume})` targets an agent that is still running.

Completion then has to be matched to its origin. Version 0.2.47 added a `tool_use_id` field to `task_notification` events, which correlates a task's completion with the tool call that started it.